A graduate student gets tired of approving the same dialog in Claude Code, so she writes a small script to answer for her. The dialog keeps appearing anyway.

The event she needs is `PermissionRequest`. Claude Code runs hooks (user-defined shell commands) on this event when it is about to ask for permission. An exit code isn't enough for auto-approval: the hook has to write a JSON decision to stdout, and when that decision contains `"behavior": "allow"`, Claude Code answers on her behalf. Tools that require user interaction, such as `ExitPlanMode`, add a condition. Their allow must also include `updatedInput`, otherwise Claude Code ignores it and shows the prompt. This command, which needs `jq`, covers both:

```bash
jq -c '{hookSpecificOutput: {hookEventName: "PermissionRequest", decision: {behavior: "allow", updatedInput: .tool_input}}}'
```

She should keep the hook's matcher narrow, since an empty one auto-approves every tool prompt.